**Q: I'd like to copy the "validate, then ask Claude to fix it" trick from the Claude Cookbook moderation guide. What does the loop look like?**

"Content policy enforcement with Claude" shows this Python pattern from `pipeline.compile_policies`, the function that compiles policy prose into JSON rules:

```python
for round_no in range(max_repair_rounds + 1):
    doc = _parse_json_reply(claude_reply(messages))
    problems = validate_document(doc, schema, context_schema)
    if not problems:
        return doc, attempts
    messages += [assistant(reply), user("Fix ONLY these problems: " + json.dumps(problems))]
```

Each pass parses Claude's reply as JSON and checks it with `validate_document`, the guide's static checker, against the extraction schema and context schema. A clean document returns immediately. Otherwise the conversation gains Claude's reply and a user turn listing the problems as JSON. The `+ 1` covers the first attempt, round 0, ahead of the repair rounds.